**Q: MCP server asked for two inputs. How do I send the answers back?**

Put them in the params of the retried request. The Model Context Protocol proposal SEP-2322 (Multi Round-Trip Requests, created 2026-02-03) defines this type in the TypeScript schema, and its parameters may be included in any client-initiated request:

```typescript
export interface InputResponseRequestParams extends RequestParams {
  inputResponses?: InputResponses;
  requestState?: string;
}
```

`inputResponses` is a map keyed the same way as the server's `inputRequests` map. Every key the server sent must appear there with its response, so if the server asked under `github_login` and `capital_of_france`, you answer under both `github_login` and `capital_of_france`. `requestState` carries the server's state string back to it. The current MCP specification overrides this Final SEP wherever the protocol has since changed.